**Q: I do research on language models and was partway through experiments on Claude Sonnet 4. Now that it's retired, is there any way to keep using it?**

There is a route you can try. In its June 15, 2026 notice retiring Claude Sonnet 4 (`claude-sonnet-4-20250514`) and Claude Opus 4 (`claude-opus-4-20250514`), Anthropic said that researchers can ask for continued access through the External Researcher Access Program. That option covers both retired models.

Continued access is something you have to request through the program. Anthropic's stated behavior for the Claude API after the retirement is that all requests to these two models return an error. For applications that simply need a replacement model, Anthropic recommended Claude Sonnet 4.6 and Claude Opus 4.8.